"What would we actually save, and what would we give up?" The operations lead of a hotel chain wants evidence before a rebuild. Her Claude API agent classifies guest complaints overnight, looking up booking details with tools as it goes. The proposal is to gather those details first and send everything in a single queued request.

The proposal amounts to flattening a tool loop for batch processing, and Anthropic's cookbook has a worked example. There, the flattened batch request ran at roughly half the cost of the interactive configuration.

Two tradeoffs come with it. The flattened run held its pass rate less firmly, since flattening changes how the model reasons. Prompt-cache hits inside a concurrent batch are also only best-effort. The cookbook figure is directional rather than a guarantee, so the hotel team should run both designs on its own evaluation and compare cost per completed task.